**Q: We already pay for a contract review tool, and I assumed Claude's diligence-issue-extraction skill would just read everything itself and ignore it. Is that right?**

No. The diligence-issue-extraction skill in the corporate-legal plugin of Anthropic's claude-for-legal repository tells Claude to check `ai-tool-handoff` before it reads any documents. If the category is bulk and a tool is configured, Claude is to hand off first. Both conditions have to hold. The skill names Luminance and Kira as tools that can take bulk contract review when the practice CLAUDE.md says they are in use.

Reading, materiality filtering and per-category extraction come after that check. There is a handoff at the other end as well: once findings are written in house memo format, the skill passes consents to the closing checklist.